Some commands, such as Docker invocations, may need to run outside the sandbox while the rest stay inside it. In the Python Agent SDK, you list them under the `excludedCommands` key of `SandboxSettings`, a list of strings that starts out as `[]`. The model plays no part in the exemption: an excluded command skips sandbox restrictions and runs unsandboxed automatically.

```python
sandbox_settings = {
    "enabled": True,
    "excludedCommands": ["docker *"],
}
```